**A blocking rule no longer matches after a proxy change**

If a rule that blocks requests by comparing a header or query value has stopped matching, check whether that value is now hidden from Anthropic by your self-hosted Agent Proxy. The proxy, which runs in your network for Claude Code sessions, can redact values so that they stay out of the checks it sends before forwarding requests. A side effect falls on Claude Tag bundle rules: once the compared value is redacted, a blocking rule built on that comparison no longer matches.